**Q: About to run the end-to-end eval in the Claude Cookbook RAG guide. How long does it take, and what accuracy should I see?**

The end-to-end evaluation in Anthropic's Claude Cookbook guide on retrieval augmented generation (RAG), published July 2, 2024, runs over 100 questions and prints running accuracy along the way. In a recorded run with Claude 3 Haiku generating and Claude 3.5 Sonnet judging, it took about 5 to 8 seconds per question. Halfway through, it printed:

```
Processed 50/100 questions. Current Accuracy: 0.8000
```

Expect different absolute values on current models. Running the evaluations in full may also hit rate limits, depending on your usage tier, so consider skipping the full end-to-end evaluation if you want to conserve tokens.